**My sandbox ping errored out. Does that count as blocked?**

*I tried a ping from a self-hosted Claude Managed Agents sandbox on Kubernetes and got an error, with no loss statistics. Pass?*

No. The only passing result is `100% packet loss`. Any other error proves nothing, so fix it and repeat the test. Start by listing the sandbox pods with their addresses:

```bash
kubectl -n cma get pods -l anthropic.com/role=sandbox -o wide
```

Choose two running pods in which no session has run a command. If you lack two, start two sessions of an agent that has no tools and send each one a message. Then ping the second pod from the first pod's `worker` container:

```bash
kubectl -n cma exec <first-pod-name> -c worker -- ping -c 2 -W 2 <second-pod-address>
```